**Our company has two accounts. Will thinking blocks from one work in the other?**

Only if the accounts are linked. A thinking block produced by Claude Fable 5.2 or Claude Mythos 5.2 works in the account that produced it and in accounts linked to that one.

From any other account, the outcome is easy to miss. The request succeeds, but the API drops the block before the model receives it, so the model answers without that earlier reasoning. A successful response in your second account therefore doesn't show that the blocks were accepted. If conversations move between the two accounts, confirm that they are linked.